**Scenario: a vendor moves to a new domain and the Claude Tag credential must follow**

A Bundle has a `bearer` credential, the type that adds HTTP headers to Claude's requests. It sends `Authorization` and `X-Account` to `api.example.com`. The vendor announces that traffic will shift to `example.net` and its subdomains, with the old host staying up during the move. The fix is one update through the Claude Tag API (beta, Claude Enterprise organizations only), sent as `POST /credentials/{credential_id}`:

```json
{
  "allowed_hosts": ["api.example.com", "example.net", "*.example.net"],
  "auth": {
    "type": "bearer",
    "headers": [
      {"name": "Authorization", "value": "Bearer YOUR_TOKEN"},
      {"name": "X-Account", "value": "YOUR_ACCOUNT"}
    ]
  }
}
```

The old host is repeated because `allowed_hosts`, like `path_prefixes`, is overwritten as a whole when sent. `example.net` gets its own entry because the wildcard covers subdomains at any depth and not the bare domain. The shortcuts `*.net` and `*` won't work: the API refuses a lone asterisk and wildcards across unrelated owners.

Vendor notices usually give URLs, which need trimming. Hosts with a scheme or port are refused, as are IP addresses and dotless names. A path prefix must begin with `/` and can't be only `/`.

`auth` is present because the credential will now match requests that it missed before. Leaving the secret out returns `400` with `credential_auth_required`. Both headers appear because a `bearer` update replaces the entire `auth` object. A `basic` credential follows the same rule and needs `username` and `password`.

`display_name` and `path_prefixes` are omitted, so they keep their values; sending a name would replace it. `type` must be included and must stay `bearer`. Had the vendor also switched to Basic authentication, the admin would delete this credential and add a `basic` one.